Because the member tools of Claude's computer use toolset load together as a single definition, a prompt cache breakpoint is set for the toolset as a whole. The browser use toolset works the same way. A marker written inside a member's `configs` entry is not accepted by the Claude API. The valid location for `cache_control: {"type": "ephemeral"}` is the toolset entry, which puts the breakpoint right after the toolset's definition.